When a vague assignment lands on a hospital communications team, its lead wonders at what point an AI tool should come in. So far the staff only open one at the end, to tidy wording. Miro's experience, as reported by Kate Hostetler, its Senior Product Marketing Manager, points the other way. She told Anthropic that where her team reaches for Claude Cowork has changed: less as the last step in a process, cleaning up and formatting, and more as the first step, "when you're still figuring out what you're trying to do." The shift came from using Cowork to work out how to approach an ambiguous project before there is anything to draft. Following that pattern, the lead would bring the unclear assignment to Cowork at the start.